**Where a Claude Code status line script gets its data**

To show the session, directory, model or cost in Claude Code's bottom bar, a script reads standard input, where one JSON object arrives. Identity and location sit under `session_id`, `session_name`, `prompt_id`, `transcript_path`, `version`, `cwd`, `workspace`, `worktree` and `pr`. Usage is reported in `cost`, `context_window`, `exceeds_200k_tokens`, `prompt_cache` and `rate_limits`. The model and modes come through `model`, `output_style`, `fast_mode`, `effort`, `thinking`, `vim` and `agent`. Some keys are omitted in certain sessions. The script that consumes this object is the status line command.

```bash
input=$(cat)
echo "$input" | jq -r '.cwd'
```